Suppose a subagent named `code-reviewer` exists both in your personal `~/.claude/agents/` folder and in a project's `.claude/agents/` folder. Claude Code uses the project copy, because the project location ranks 3 and the personal one ranks 4. A session definition passed with the `--agents` flag (rank 2) would beat both, and an organization-wide definition from managed settings (rank 1) beats everything. A plugin's `agents/` directory, which applies where the plugin is enabled, sits last at rank 5. This ranking is the priority of subagent locations, and it resolves name clashes between scopes.